The `publish` command of the `mcp-publisher` CLI targets the MCP Registry at `https://registry.modelcontextprotocol.io`, which hosts metadata about Model Context Protocol (MCP) servers and is currently in preview. When the command succeeds, it prints a confirmation line and then a line with the server's name and version. For a server named `io.github.my-username/weather` at version 1.0.1, running `mcp-publisher publish` produces output like this:

```text
Publishing to https://registry.modelcontextprotocol.io...
✓ Successfully published
✓ Server io.github.my-username/weather version 1.0.1
```